# Support reply: "I cleared everything and the channel still has a setting"

**The question.** An administrator cleared the settings of a Slack channel that is shared across the company's whole Enterprise Grid (Slack's group of workspaces under one company), using the Claude Tag API. A setting still applies, and the workspace named as its source can't be fetched.

**The reply.**

Your reset worked as designed. In the Claude Tag API, which is in beta for Claude Enterprise organizations only, clearing each setting resets a channel while preserving its sessions and memory. A reply mode is the exception, because it can't be cleared. Had the request come back with `runner_pool_restricted`, the remedy would have been to resend it minus the environment setting.

A cleared channel still inherits, and that includes whether Claude is on. Look at where this one is stored. A channel shared with an entire Grid can be kept under the Grid's Slack org ID, which begins with `E`, in place of a workspace ID. You'll see that value in the channel's `slack.workspace_id`, and passing it as `slack_workspace_id` to List Slack Channels returns the channels stored this way.

Such a channel inherits whatever an owner stored on the Grid itself. The setting's source reports the type `slack_workspace`, yet Get Slack Workspace answers `404` for that source's ID. Open claude.ai to see those values.

One more item may be left over. Clearing settings doesn't take away the channel's own Claude Tag Bundle attachments. If you want those gone too, detach every Bundle.